**Writing trace files for my tool-using Claude agent's eval. Which fields does a turn need, and which can I skip?**

In the `/claude-api build-eval` layout, `traces/<id>_rep<k>.json` is a JSON list of turns. Every turn has `role` and `content`; `thinking`, `name` and `attachments` are optional. The `role` is one of `system`, `user`, `assistant`, `tool_call` or `tool_result`.

Give each tool call its own `tool_call` entry, with the tool's `name` and the pretty-printed arguments as `content`. Its result is a separate `tool_result` entry. Extended thinking goes in `thinking` on whichever assistant or `tool_call` turn it preceded:

```json
[
  {"role": "user", "content": "What's AAPL trading at?"},
  {"role": "tool_call", "name": "get_quote",
   "content": "{\n  \"symbol\": \"AAPL\"\n}",
   "thinking": "Need the current price."},
  {"role": "tool_result", "content": "{\"price\": 187.42}"},
  {"role": "assistant", "content": "AAPL is trading at $187.42."}
]
```